**Batch jobs on Bedrock go without attribution**

Work submitted to Amazon Bedrock as a batch inference job must not include a user profile ID, and since a request lacking the ID isn't attributed to an end customer, batch work stays unattributed. To attribute Claude usage on Bedrock, use the paths where user profiles function. These are `bedrock-mantle` (Claude in Amazon Bedrock) and, on `bedrock-runtime` (Claude on Amazon Bedrock), `Converse`, `InvokeModel` and the Messages API, streamed or not.